`ZOOM_APP_CLIENT_ID` and `ZOOM_APP_CLIENT_SECRET` are environment variables for a Zoom App, meaning an app that appears within the Zoom meeting interface. According to the in-meeting apps guide in the partner-built Zoom plugin (anthropics/knowledge-work-plugins), both take their values from the Zoom Marketplace App Credentials. The guide describes each of the two with the same words, "Marketplace App Credentials".